An industry analyst is updating a chart of which software vendors sell through Anthropic's partner catalog, and she needs the newest names sorted by category.

The catalog is Claude Marketplace, where teams find partner tools and services to help them get more from Claude. Anthropic's announcement of November 4, 2026 added fourteen partners in four groups:

- Securing code and systems: Chainguard, Checkmarx, Cyera, Rubrik and Tanium.
- Development infrastructure for engineering teams: Datadog and Netlify.
- Marketing and creative work: AirOps, Runway and Webflow.
- Productivity apps: Asana, Glean, monday and Zoom.

Security was the largest group, with five partners, and development infrastructure the smallest, with two. The analyst should note that these are the latest additions rather than the whole catalog, which Anthropic put at over 25 partner agents and products on that date.